**When a cloud task disappears after 30 days**

Thirty days in the off state can end in automatic deletion for a Claude Code cloud scheduled task that switched itself off, for instance once its one-off run was over. To remove a task yourself rather than wait, go to its detail page, open the menu beside its name, and select **Delete**. Cloud scheduled tasks were previously known as routines and are in research preview.